**Anthropic support messages in an Enterprise Admin Console deployment**

Messages that administrators or users send to Anthropic support from claude.ai are stored data when an organization manages Claude Desktop through the Enterprise Admin Console. Both Anthropic and its support vendor store each conversation. The stored conversation can identify the sender by name, email address, account ID, and role, and it can carry details about the organization, such as the organization's name and plan.